A Claude model's weights are where everything it "knows" lives, including general programming knowledge such as TypeScript, popular frameworks or idiomatic Go. They are set during training and are read-only by the time users send requests. Nothing in a prompt, a CLAUDE.md file or the context changes them. Lydia Hallie's July 7, 2026 article on Claude Code adds that the word inference simply means using the model after training is done, with the weights fixed.